**"Restore a backup": why the certificate step sits in the middle**

"Restore a backup" is the Claude Enterprise MCP tunnel procedure for a Docker Compose install that lost all of `data/` and has a current backup of it. It begins by restoring the directory with the same owner and mode it had. Next comes an update of the server certificate, needed because the copy inside the backup may have expired. Both containers are created again last. On a research preview tunnel, the procedure applies from release 3.0.0 onward.